A university IT coordinator has switched off several of Claude Desktop's built-in tools, limited the folders that the app may use, and hidden one of its tabs. For the help desk's notes, she wants to know which of these choices a laptop remembers between launches.

She made the choices in the Enterprise Admin Console. From Claude Desktop 2.7032.0, each device keeps a copy of part of the last downloaded configuration and applies it at the next launch, before the current configuration has downloaded. That copy can hold the **Disabled built-in tools** list, and also the **Skip WebFetch domain check** switch turned on. It doesn't hold other lists, such as the folders and network hosts that the app may use. It also doesn't hold whether the Claude and Code tabs are available. Of her three choices, only the tool list can be in the copy.